Salesforce in Claude currently works in two places: chat and Claude Cowork (web and desktop). It is a plugin built by Salesforce that brings an organization's Salesforce data and workflows into Claude. Because it is in beta, members can use it in those places only when their organization is on a paid Claude plan and Salesforce has approved it through the beta sign-up.